An AI system's usefulness is limited by the information available to it, in the view of one manufacturing CEO, and so data is where a company adopting AI should begin in practice. He put it as AI being "only as useful as what it can see." The recommendation came from David Humphreys of TAMKO Building Products, an asphalt shingle maker that uses Claude, when Anthropic asked him for a practical first step.